**The asset side of the balance sheet in the initiating-coverage skill**

Anthropic's anthropics/financial-services repository on GitHub includes an equity-research plugin, and that plugin contains a skill called initiating-coverage. Task 2 of the skill, Financial Modeling, produces an Excel model. Its Step 6 tells Claude to build a full balance sheet with 35-45 line items.

The template runs across nine annual columns. Four of them, 2021A through 2024A, hold actual years, and five, 2025E through 2029E, hold estimated years.

Assets come first and fall into two groups. The current group has five lines: Cash & Equivalents, Accounts Receivable, Inventory, Prepaid expenses and Other current assets. These add up to Total Current Assets.

The non-current group opens with three lines for property, plant and equipment (PP&E): the gross amount, accumulated depreciation and the net amount. Accumulated depreciation is written in parentheses to mark it as a negative. Intangible assets, goodwill and other non-current assets follow, then a non-current total, and finally Total Assets.

This excerpt shows the asset rows for the first two columns, with XX as the placeholder for a value:

```
BALANCE SHEET           2021A   2022A

ASSETS
Current Assets:
  Cash & Equivalents    XX      XX
  Accounts Receivable   XX      XX
  Inventory             XX      XX
  Prepaid expenses      XX      XX
  Other current assets  XX      XX
Total Current Assets    XX      XX

Non-Current Assets:
  PP&E, gross           XX      XX
  Accumulated Depr.     (XX)    (XX)
  PP&E, net             XX      XX
  Intangible assets     XX      XX
  Goodwill              XX      XX
  Other non-current     XX      XX
Total Non-Current       XX      XX

TOTAL ASSETS            XX      XX
```

Balance Sheet is one of the six essential tabs in the finished workbook. The others are Revenue Model, Income Statement, Cash Flow Statement, Scenarios and DCF Inputs.